Cost per completed task is the unit for pricing candidate Claude models, and it should be measured on your own traffic. Per-token price lists do not predict how candidates will rank, so the larger model at reduced effort belongs in the comparison. Anthropic's runs on one coding subset illustrate the gap: a model with twice the token prices of the tier below it, run at `low` effort, matched that lower model at its default effort for about 7% more per solved task.